**An annotated Python script that compares an Entra token with Claude API federation settings**

When an Azure Kubernetes Service pod using Entra Workload Identity fails to exchange its Microsoft Entra token for an Anthropic access token, read the deny reason in the Claude Console first. Then decode the token and test four common causes. This plain Python script does that, given the decoded claims saved as JSON and values copied from the federation issuer (your tenant's issuer record) and the federation rule (the claim match).

```python
import json
from pathlib import Path

token = json.loads(Path("decoded_claims.json").read_text())

issuer_url = "https://login.microsoftonline.com/<TENANT_ID>/v2.0"
max_jwt_lifetime_seconds = 7500
audience = "<APP_ID>"
matched_claims = ["oid", "tid"]

print("issuer ok:", token["iss"] == issuer_url)
print("lifetime ok:", token["exp"] - token["iat"] <= max_jwt_lifetime_seconds)
print("audience ok:", token["aud"] == audience)
print("missing claims:", [c for c in matched_claims if c not in token])
```

*Issuer.* Strict equality is intentional, since any difference from `iss` fails the exchange. A v2.0 token carries the URL shown, and a v1.0 token carries `https://sts.windows.net/<TENANT_ID>/`. One JWKS (the signing key set) serves both URLs, so discovery mode works whichever you register.

*Lifetime.* The **Connect workload** wizard's Microsoft Entra tile sets `7500`. A tenant token-lifetime policy or Continuous Access Evaluation (CAE) can stretch a `client_credentials` token beyond 7,500 seconds. In that case, raise `max_jwt_lifetime_seconds` on the issuer, and keep in mind that a leaked Entra token then stays exchangeable for longer.

*Audience.* Here `<APP_ID>` is the client ID of the app registration that represents the Claude API audience, which is what `aud` holds in v2.0 tokens. A v1.0 token holds an identifier URI such as `api://<APP_ID>` instead. Copy the decoded value into the rule exactly.

*Missing claims.* The list must come back empty, because a rule cannot pass on a claim that the token lacks.